**Where does the law school clinic plugin keep the question lists it uses for new client interviews?**

They live in `legal-clinic/skills/client-intake/references/intake-templates/` in Anthropic's claude-for-legal GitHub repository. The legal-clinic plugin, titled Claude for Law School Clinics, calls them practice-area intake templates, and they serve its `/client-intake` skill. The directory holds one file per practice area that the clinic handles, so each area of law has its own template file. The plugin is built for law school clinics, where law students supervised by clinical professors provide free legal services to people who can't afford representation.